Three JSON fields come back when a Claude Code plugin agent is generated with AI assistance: `identifier` holds the agent's name, `whenToUse` holds the triggering text beginning "Use this agent when...", and `systemPrompt` holds the instructions beginning "You are...". The author then converts these values into an agent file with frontmatter. The prompt that requests this shape belongs to the plugin-dev toolkit's agent-development skill, and its full template is the file `examples/agent-creation-prompt.md`.